# Reference: computer and browser tools by Haiku model and platform

Two kinds of interface automation matter when choosing between Claude Haiku 4.5 and Claude Haiku 5.5: computer use, and the browser use tool, which handles tasks inside webpages. Each is declared under a dated identifier, and support differs by model.

| Identifier | Feature | Beta header paired with it | Support |
| --- | --- | --- | --- |
| `computer_20250124` | Computer use | `computer-use-2025-01-24` | Claude Haiku 4.5; a 400 error on Claude Haiku 5.5 |
| `computer_20251124` | Computer use | `computer-use-2025-11-24` | Accepted by Claude Haiku 5.5 on Amazon Bedrock |

| Toolset | Feature | Support |
| --- | --- | --- |
| `computer_toolset_20260801` | Computer use | Claude Haiku 5.5 |
| `browser_toolset_20260801` | Browser use | Claude Haiku 5.5; not supported by Claude Haiku 4.5 |

**Computer use in general.** The standard route on Claude Haiku 5.5 is the toolset. An integration coming from Claude Haiku 4.5 drops the `computer-use-2025-01-24` header, puts `{"type": "computer_toolset_20260801"}` in `tools` where the old entry stood, and then makes the remaining request and agent-loop changes that Anthropic gives for migrating from `computer_20251124`.

**Computer use on Amazon Bedrock.** Claude Haiku 5.5 takes either of two declarations on this platform: the toolset, or `computer_20251124` sent with the `computer-use-2025-11-24` beta header. The model ID there is `global.anthropic.claude-haiku-5-5` on the `bedrock-runtime` endpoint and `anthropic.claude-haiku-5-5` on `bedrock-mantle`.

**Work inside webpages.** An agent whose job lives in a webpage can use `browser_toolset_20260801`. Since Claude Haiku 4.5 has no support for that tool, adopting it requires a model that does, such as Claude Haiku 5.5.